**First time filling in the MCP charter template, and some headings have "(WG only)" next to them. Does that mean an interest group isn't allowed to use those parts?**

An interest group is allowed to use them. In the Model Context Protocol (MCP) group charter template, **(WG only)** marks a section that a working group (WG) is required to complete. For an interest group, the same section is optional.

So the answer depends on the type of group you are chartering. A working group's charter has to include every **(WG only)** section. An interest group can either fill such a section in or leave it out. To see the template completed for each type, compare the Transports charter, which belongs to a working group, with the Security charter, which belongs to an interest group.